Two teams at a freight-rail maintenance company are each retiring an old certificate signer. One team originally handed its deployment a signer and its key, and the other supplied a finished server certificate. A developer writing a shared checklist asks whether the retirement step differs.

For a Claude Enterprise MCP tunnel, the revocation step is the same in both procedures, "Replace your own CA" and "Replace the CA of your server certificate." Once the tool-call test of the tunnel has passed, an Owner (Owner or Primary Owner) opens the tunnel's page from **Organization settings > Tunnels** in claude.ai. Under **Certificates**, the Owner revokes the certificate authority (CA) that has the old fingerprint, which each team recorded in its first step.

The checklist should keep the warning too: requests fail immediately on any install still using a revoked CA, until an Owner adds it again or you replace it.